Mirela maintains overnight data jobs at a research lab, and the lab's identity provider signs tokens that stay valid for two hours. She wants to know whether her Anthropic organization can be set to allow tokens that live that long.

The `anthropic_federation_issuer` resource in the Anthropic Terraform provider (public beta) has an optional number, `max_jwt_lifetime_seconds`. It is the maximum allowed spread from `iat` (issued-at time) to `exp` (expiry time) for assertions from that issuer. The default is 3600 seconds, or 1 hour, which is shorter than her tokens' lifetime. The range is 1 to 176400 seconds, up to 49 hours, so she can add this line to the resource:

```terraform
max_jwt_lifetime_seconds = 7200
```

Her tokens must carry both `iat` and `exp`. An assertion with a missing `iat` is rejected.